Each time Elif, a web developer on Windows, has her assistant clear the build folder before a fresh build, it stops to ask her or declines outright. Her cleanup runs in Git Bash and looks like this:

```bash
cd out && rm -rf *
```

The `rm` here has a target that isn't written out: the command changes into `out` and deletes `*` instead of naming the path. Claude Code 2.1.358 improved how auto mode handles this case on Windows. Auto mode now checks an `rm` in Git Bash whose target isn't written out, instead of asking or refusing. For Elif, updating to 2.1.358 means that such a command gets checked by auto mode.